**Q: I was browsing the Brand Voice plugin's sample emails and noticed figures like "23% of qualified pipeline". I assume those are real benchmarks that Claude can drop into my own outreach?**

No, those numbers should not be reused. The before/after examples in the brand-voice-enforcement skill of Brand Voice, Tribe AI's plugin for Claude Cowork, are written for a fictional B2B SaaS company and exist only as illustration. The reference file, before-after-examples.md, gives Claude this instruction: "During enforcement, replace all specifics (data points, product names, metrics) with data from the user's actual brand guidelines and context." A statistic such as the 23% figure shows what a data-driven sentence looks like. In real output, the data points, product names and metrics have to come from your own guidelines and context.